"What is the long-term market opportunity?" is an analyst question rather than a diligence item, and so is "How defensible is X?", according to the S&P Global plugin's tear-sheet skill. A list of things a corporate development team must check before bidding on a target should therefore leave out open-ended strategic questions of this kind. Both appear as bad examples for the open questions bullet under Integration Considerations in the skill's Corporate Development (Corp Dev) tear sheet template.